Kofi, a marketing operations analyst, works on a long reporting job in Claude Code's Code Mode and picks it up again each morning. He opens every resumed session with the same reminders: yesterday's script variables no longer exist, don't throw away changes without asking, and don't publish a duplicate of the report.

Claude Code 2.1.332 (November 25, 2026) improved Code Mode on those points:

- On resuming a session, Claude is told up front that its earlier script variables are gone.
- Claude confirms before discarding changes in a worktree, a separate git working copy.
- Claude reads artifact files before publishing them.
- Claude updates an existing artifact instead of creating a second one.

The variables themselves are still lost on resume; the improvement was that Claude is informed. Kofi can check his version with `claude --version`.